**Where to find each detail of a notice from Anthropic**

The text of a compliance review notice is in `message`, and the time Anthropic sent it is in `created_at`. The receiving organization appears as a UUID in `organization_id`, while the notice's own `rvn_...` identifier is in `id`. Related cases, the notice category and any requested answer time are in `case_ids`, `kind` and `respond_by`. Together these make up the object whose `type` is always `compliance_review_notice`, which List Review Notices returns in the Claude API's beta Compliance API.

```json
{
  "id": "id",
  "case_ids": [
    "string"
  ],
  "created_at": "2019-12-27T18:11:19.117Z",
  "kind": {
    "type": "response_requested"
  },
  "message": "message",
  "organization_id": "organization_id",
  "respond_by": "2019-12-27T18:11:19.117Z",
  "type": "compliance_review_notice"
}
```